**The three alts platforms behind the alts-brief skill**

Claude for Financial Advisors is Anthropic's plugin of advisor workflows for Claude Cowork, published in the GitHub repository anthropics/claude-for-financial-advisors. Its alts-brief skill prepares a meeting-ready brief on a client's alternative investments ("alts"). Step 1 of the skill gathers the alts book from three platforms: iCapital, Addepar and CAIS. Some households hold funds on more than one of them, so the skill sends a read, meaning a data pull, to every platform and uses each one that returns data.

The skill describes the three platforms differently. iCapital is the alts platform book of positions, valuations and cash flow, together with performance metrics that iCapital itself computes. CAIS is the alts platform book for funds held through CAIS. Addepar shows public and private holdings in one view, with lookthrough into the underlying holdings of private funds. It names the funds it holds, classifies them by strategy and vintage year, and is the path for capital calls, cash coverage and reconciliation.

Addepar comes with one warning. Its commitment and unfunded figures may come back empty. Claude is told to take those figures from another alts platform that returns them, or to mark the cells, rather than report a zero as though the household had no commitment.

When more than one platform answers, the skill has Claude label each figure with the platform it came from instead of merging everything into one undifferentiated list. Two reasons are given: the advisor needs to know which system to open to act on a row, and the platforms are not reconciled to each other. A figure from one platform is never to be presented as though it came from another.